**How the support-desk plan assigns verdicts**

The GitHub repository anthropics/single-agent-loop-kit includes a support-desk example, a multi-agent customer support app in which a router passes requests to specialist subagents. Its "as-tool" example run contains `PLAN.md`, a single loop plan that Claude Code wrote from an audit dated 2026-10-09. The plan gives every agent one of five verdicts (`main`, `merge:<agent>`, `fold`, `as-tool` or `keep`), together with a one-sentence reason, evidence and a confidence level.

The evidence is partly file references and partly measured traffic. Traffic and token figures came from running `traces/traces.jsonl` through `coupling_map.py`. That file held 200 traces and 322 subagent calls from 2026-09-01 to 2026-09-02, and `single-loop/inventory.tsv` is the backing record.

The router received `main`. It routes every request and already writes the final reply, so it is the agent that becomes the single loop.

Orders and shipping were merged with each other, as `merge:shipping` and `merge:orders`. Shipping followed orders in 96 of the 96 traces that included shipping, which was 48% of all traces. It cannot start without the orders result and reads about 760 input tokens per call, while the only job orders has in that chain is to hand over a tracking id.

Returns and account were both marked `fold`. Returns is a four-step procedure over three API calls with nothing that needs its own context; it used about 2,700 input tokens per call and appeared in 25% of traces. Account is two sentences of prompt over three API calls, at about 1,060 input tokens per call in 15% of traces. The plan rated all five of these verdicts high confidence.